**Would the agent notice if its memory changes weren't being saved? I'm trying to work out which failures it can react to.**

That depends on the kind of failure. With a self-hosted worker for Managed Agents (beta), a refused write to a read-only memory store comes back to the agent as a tool error, so the agent is told about it. A sync failure behaves differently: the worker records it in its own log and doesn't report it to the session. To catch sync problems, you have to watch the worker logs yourself, because nothing about them arrives through the session.